**Checklist for a kickoff ticket: prerequisites for end-customer ZDR?**

Three items belong on it for offering zero data retention (ZDR) on Claude:

1. **An organization for end-customer traffic.** Find out whether your company's own usage needs a separate organization.
2. **User profile IDs on requests.** Send one on requests for the end customers you offer ZDR to. That means creating user profiles, attributing requests, and then checking your traffic. On a cloud platform, check what to link first.
3. **An admin who can accept the terms.** Identify who that is and how to open the Verification Portal.

Items 1 and 2 don't have to be complete before you get the terms.